**Recovering a dead-host Claude Code session from the shell**

Reopening a background session whose terminal host process died can take one attempt or two from the command line. One suffices when the session is already marked failed for the dead host. Otherwise the first attempt exits after reporting `Couldn't attach to <id> — This session's terminal host process died (the conversation is saved)`, and the next one announces `Session <id>'s terminal host died — restarting it on a fresh one…` before the session reopens. This doesn't apply to rows running a shell command. The Claude Code command for both attempts is:

```bash
claude attach <id>
```